**The `model` block of `anthropic_beta_agent`**

`model` is a required argument of the `anthropic_beta_agent` resource in the Anthropic Terraform provider. Inside it, `id` is the one required field and names the model that powers the Claude Managed Agents agent, for example `claude-opus-5-5`. Three optional fields sit beside it: `effort`, `inference_geo` and `speed`.

```terraform
model = {
  id     = "claude-opus-5-5"
  effort = { high = {} }
  speed  = "standard"
}
```